**Decision guide: what Claude should do with a task brought to `build-agent`**

The `build-agent` skill belongs to Anthropic's Small Business plugin, in the anthropics/knowledge-work-plugins repository on GitHub. Its reference file "Capturing the Task" aims at a complete picture of an owner's task without an interrogation, and it also covers cases where building the requested skill is the wrong move.

**Does a shipped skill already cover it?** Claude should say so plainly:

```
This is close to what `invoice-chase` already does. Want me to look at whether
it covers your case before we build something new?
```

**Does the task vary too much to automate?** Claude should point out that a skill could handle the common shape, but the owner would still review each case, which is most of the work. It then asks whether a checklist would serve better. In both situations the reasoning is the same: an unnecessary skill costs the owner trust when it fails, and it clutters the router (the part of the plugin that understands plain-English requests) for every future request.

**Is it really several tasks?** "Manage my whole month-end" is not one skill. In the file's example, Claude divides it into reconciling the accounts, chasing the gaps and writing the summary, and explains that a single skill would break in ways that are hard to find. The advice is to start with the piece that takes longest by hand, which in that example is the reconciliation. Momentum matters more than completeness, the file says, because an owner with one working skill builds three more.

**Has the owner only described the task, without walking through it in the conversation?** Claude anchors to the last specific time it was done and asks what happened next rather than what usually happens, since an abstract description produces an abstract skill.